Any Amazon Bedrock customer gained self-serve access to Claude Opus 4.7 and Claude Haiku 4.5 from the Bedrock console on April 16, 2026. The models were offered across 27 AWS regions, with regional endpoints as well as global ones, and are called through the Messages API at the path `/anthropic/v1/messages`. Anthropic calls this offering Claude in Amazon Bedrock.